A Claude Enterprise user who doesn't want to choose between chat and Cowork up front can begin every conversation the same way and state what they need. Claude makes the call between replying quickly and running a larger task, and it takes on the larger task only if the work requires one. This combined experience is called unified Claude. Organizations with customer-managed encryption keys, the HIPAA-ready configuration, or zero data retention for Claude Code can't get it yet.